# Update planning: how file exchange differs by Claude Desktop version

Administrators of Claude Desktop on 3P who let Claude exchange files with managed MCP servers (the connectors in `managedMcpServers`) will see different behavior across versions.

**Before 19.56994.0.** Limits count per call. One call's files can add up to 100 MB for sending and 25 MB for saving, and Claude puts no separate question about files to the user.

**19.56994.0 or later.** Limits count per file: up to 499 MB for a file that Claude sends, with lower caps for Gmail, Google Drive, and Microsoft 365, and up to 500 MB for a file that it saves.

**20.10192.0 or later.** `mcpFileUploadsEnabled` reaches more servers. If the key is already `true`, a device gains these abilities the moment it updates:

* Google's Gmail server: attachments on emails and drafts, 10 MB each and 23 MB for the email.
* Google's Drive server: uploads of about 7 MB each.
* OneDrive and SharePoint: files of 10 MB each, through Anthropic's hosted remote Microsoft 365 connector or an organization-hosted server that has Anthropic's `sharepoint_upload_file` or `sharepoint_update_file` tool.

These versions also strip location and camera details from JPEG, PNG, WebP, HEIC, and AVIF photos before sending. Details that the app can't read remain. Photos that Claude uploads to Google Drive keep their location and camera details when the user signed in to Google's own Drive server and not to a gateway in front of it, and anyone who can open such a photo in Drive can see where it was taken.

**20.12914.0 or later.** One call in a Code session can yield up to 1,000 saved files, with a cap of 5 GB each and 50 GB in total.